**The `CLAUDE_AX_SCREEN_READER` environment variable**

`CLAUDE_AX_SCREEN_READER` is an environment variable for Claude Code. Setting it to `1` turns on screen reader mode, an opt-in mode of the Claude Code CLI that renders the interface as plain text for screen reader users.

```
CLAUDE_AX_SCREEN_READER=1
```

The variable is an alternative to the `claude --ax-screen-reader` flag and to the `"axScreenReader": true` setting, which enable the same mode.